`App` from `@modelcontextprotocol/ext-apps`, the MCP Apps SDK, is the starting point for messaging Claude from an MCP App's view, one rendered instance of the app's UI in Claude. This TypeScript script creates and connects the app, calls `app.sendMessage` inside try/catch on a click, and shows a separate status for no error, `isError` and a rejection. The HTML needs `<button id="plan">` and an element with `id="status"`.

```ts
import { App } from "@modelcontextprotocol/ext-apps";

const app = new App({ name: "Shopping list", version: "1.0.0" });
await app.connect();

const button = document.querySelector("#plan");
const status = document.querySelector("#status");

button?.addEventListener("click", async () => {
  let message = "Continue in the conversation.";
  try {
    const { isError } = await app.sendMessage({
      role: "user",
      content: [
        { type: "text", text: "Plan three dinners from this shopping list: milk, eggs, rice, and spinach." }
      ]
    });
    if (isError) {
      message = "Claude didn't take the request.";
    }
  } catch {
    message = "The request couldn't be confirmed.";
  }
  if (status) {
    status.textContent = message;
  }
});
```